A sales manager returns from two weeks of leave to a busy deal channel with hundreds of messages. She needs to know where the deal stands and what the customer last requested, and a quarterly business review is due soon.

Claude Tag, which is in beta, works like a shared teammate in every deal channel. Team members tag @Claude to catch up on where deals stand, to pull what the customer asked for on the last call, or to draft mutual action plans. Anthropic says sellers and managers work from the same context.

Larger jobs are handled differently. Something like a quarterly business review runs in the background and can be shared in a thread. The manager can tag @Claude for the catch-up while the review is prepared.